Phase 2 of the Parameter Fixation Strategy, in the scientific-problem-selection skill of Anthropic's Bio-Research plugin, is a case study called the GLP-1 Example. The proposed project is to engineer a T cell to produce GLP-1 (glucagon-like peptide-1) for continuous supply. In the skill's analysis, this proposal fixes two parameters at once: the problem, which is improving GLP-1 receptor agonist delivery characteristics, and the solution, which is an engineered T cell. The skill calls the result a poor technique-application match.